`external_key.failed` and `external_key.recovered` are the two encryption key events in Claude Platform organization webhooks, a beta feature of the Claude API. They report on customer-managed encryption keys (CMEK). Anthropic sends `external_key.failed` when your key management service (KMS) keeps refusing its use of a key, for instance because someone disabled the key or took away Anthropic's access. `external_key.recovered` follows only after a failure event was sent, once Anthropic uses the key and it works again. The prefix comes from the Admin API, where such a key is called an external key.